Passing `null` or an empty `Optional` as a credential is harmless on a Java SDK v3 builder for the Claude API, because only real values count toward the limit of one. The limit spans `configurationProvider`, `authToken` and `apiKey`, and it holds for `AnthropicBackend`, `AnthropicOkHttpClientAsync` and `AnthropicOkHttpClient`. Going over it on API version `2026-10-21` is reported by `build()`, which lists the conflicting settings in an `IllegalStateException`. A valid builder looks like this:

```java
AnthropicClient client = AnthropicOkHttpClient.builder()
    .apiKey(apiKey)
    .build();
```